**`srt-win acl forget` in Anthropic Sandbox Runtime (srt)**

`srt-win acl forget` removes the write grants that Anthropic Sandbox Runtime (srt) keeps on `allowWrite` roots between sessions on Windows (alpha). It works on one root or on all of them, and `windows-uninstall` removes the grants too. `srt-win user status` shows which ones exist.

```
srt-win user status
srt-win acl forget <root>
srt-win acl forget --all
srt-win acl forget --all --force
```

The `--force` form is for a kept root that can no longer be located, such as one on a removed drive: it drops that root's record and reports it.